Anyone looking for `ackReaction` or `replyToMode` in the Claude Code iMessage plugin will find that the channel has no such settings. Tapbacks, edits and threaded replies in iMessage depend on private API, which puts them out of reach of the plugin's sending method. That method, capable of sending messages but none of those three actions, is AppleScript, and it explains why the delivery configuration is small.